**Q: I researched a company that turned out not to be in Common Room. I assume Claude will offer to add it for me?**

Yes, it is told to. When a researched company isn't in Common Room, the account-research skill of the Common Room plugin has Claude ask, "Want me to save [Company] to Common Room?" Nothing is created unless you agree.

If you say yes, Claude creates the organization with commonroom_create_object. What it passes depends on how the lookup went. When Prospector, which holds companies outside your workspace, found the company, Claude passes `prospectorCompanyId`. Otherwise it passes the domain.